**`results_url` on a `MessageBatch`**

`results_url` is a URL that points to a `.jsonl` file containing the results of the requests in a Claude Message Batch. The field is a string or null on the `MessageBatch` object, and it is specified only once processing ends. The results in the file are not guaranteed to follow the order of the requests. Match them with `custom_id`, the unique ID that the developer assigns to each request when creating the batch.

```json
{"results_url": "https://api.anthropic.com/v1/messages/batches/msgbatch_013Zva2CMHLNnXjNJJKqJ2EF/results"}
```